**Reporting 50 out of 100 in MCP**

Suppose a Model Context Protocol (MCP, version 2026-07-28) server is halfway through a request that the client tagged with the token `abc123`. It can report 50 out of 100, with the text "Reticulating splines...", in one message:

```json
{"jsonrpc": "2.0", "method": "notifications/progress", "params": {"progressToken": "abc123", "progress": 50, "total": 100, "message": "Reticulating splines..."}}
```

The client's request held the token in `params._meta`, whereas this message lists it at the top level of `params`, next to the numbers. The message is a `notifications/progress` notification.